A student has just added resource reading to the CLI application in the Claude Academy course "Introduction to Model Context Protocol". She picks a document with "@", sends her question, and watches for the AI model to go and look the document up. No lookup appears, and she suspects a bug.

This is the intended behavior. The document is a Model Context Protocol (MCP) resource, information that a server exposes for direct inclusion in prompts. After she selects it with "@", the application puts the resource content directly into the prompt and sends everything to the AI model, without requiring additional tool calls. The application has already fetched the content from the MCP server with a ReadResourceRequest.